**Why new readers go quiet**

Everyone who signs up for a birdwatching newsletter on beehiiv receives a run of introductory emails. Its editor has noticed that many newcomers seem to vanish before the last one, and he cannot tell at which point or for what reason.

That run of emails is a welcome series, one example of a beehiiv automation. The Beehiiv plugin from the Claude marketplace includes `automation-dropoff`, which finds where subscribers disengage from or leave such an automation and explains why. It is meant for questions about how a welcome sequence or an automation is performing.

After adding the plugin to Claude, the editor can ask, "How is my welcome sequence performing?" Both halves of his problem fall within what `automation-dropoff` does: it locates the point where readers drop away, and it gives an explanation.